**Q: How did the support staff at Gumroad feel their job changed once they had Claude? I'm curious about their side, since the CEO's view is easy to find.**

Vatsal Kaushik, a member of Gumroad's customer support team, described it as a step up. In Anthropic's case study on the creator e-commerce platform he said, "Claude has effectively promoted us customer supporters at Gumroad." He drew a before-and-after contrast. Just months earlier, the team primarily answered creators' questions after they reached out. With Claude, he said, "not only do we resolve queries faster but also actively improve the platform by shipping features and squashing bugs." By his account the role kept its original duty of resolving queries and gained feature work and bug fixing.